Keeping one client's files away from work done for another is the stated purpose of a setting in the claude-for-legal regulatory-legal plugin. According to the matter-workspace skill, when that setting is in its default position, `off`, a skill operating inside one matter never reads files from any other matter's folder, and the skill names this confidentiality guarantee as the reason the setting exists. It lives in the practice-level CLAUDE.md as the `Cross-matter context:` flag.